**`compact_20260112`: threshold compaction on the Claude API (beta)**

The `compact_20260112` edit tells the Claude API to replace a conversation's earlier turns with a summary once the prompt reaches a token count. It goes in `context_management` and requires the `compact-2026-01-12` beta. The trigger value cannot be lower than 50,000. Whichever request crosses the threshold writes the summary first and answers afterward, so that turn takes longer. In this Python example, `request` holds the conversation's usual parameters.

```python
trigger = {"type": "input_tokens", "value": 50000}
message = client.beta.messages.create(
    **request,
    betas=["compact-2026-01-12"],
    context_management={"edits": [{"type": "compact_20260112", "trigger": trigger}]},
)
```